**Keeping an in-process MCP tool out of Claude's context (TypeScript Agent SDK)**

To stop Claude from using one tool on an in-process MCP server no matter which permission mode the session runs in, even `bypassPermissions`, have Claude Code strip the tool from Claude's context. The setting for this is `always_deny` in the tool's policy entry:

```typescript
records: {
  ...records,
  tools: [{ name: "delete_record", permission_policy: "always_deny" as const }]
}
```

Here `records` comes from `createSdkMcpServer()`. The removal works from Claude Code v2.1.324, and policy lists start at Agent SDK v0.3.301. The block applies to Claude, so a plugin mod's own call may still go through unapproved.